On Wednesday night, a bakery owner asks Claude whether she can pay her staff on Friday, and one of her connected tools is not responding. She wants to know whether the planning can go on.

Under the plan-payroll skill in Anthropic's Small Business plugin, the answer depends on which tool failed. The ledger is the accounting system: MYOB, NetSuite, QuickBooks, Xero or Zoho Books, whichever the owner uses. If no ledger is reachable, the skill tells Claude to stop and say so by category, because the cash forecast is the foundation of the chain of forecasting, chasing invoices and preparing the run.

Other failures are handled more lightly. When a payment connector fails, or the mail connector (Gmail or M365), Claude names it and continues with the rest. A mail outage at the bakery would be reported, and the remaining work would proceed.